**Incident review: a tutoring app loses reasoning after a deploy**

*Background.* The app calls the Claude API with Claude Sonnet 5.5, a model with preserved thinking. Each `thinking` block's `signature` records the `system` prompt, `tools` and prior messages, so a change to anything already sent invalidates the blocks after it. Test traffic carried the beta header `thinking-binding-controls-2026-08-01` with `prefix_mismatch_behavior` set to `drop_block`, which drops affected reasoning instead of failing the request.

*Symptom.* Conversations that spanned a deploy lost their earlier reasoning, and so did some long lessons.

*Findings from reading the code.*

1. The deploy shipped a new prompt template, and resumed lessons re-rendered `system` from it. A restart, resume, deploy or template version that re-renders the system prompt or the opening message breaks the match.
2. The template included the client version string and today's date. Anything computed per request in `system` or the first user message is suspect: date or time, working directory, account or user line, git status, memory or instruction files re-read from disk, feature flags, model or client versions, token or turn counters.
3. Resumed lessons were rebuilt from ORM objects rather than from the stored wire JSON, meaning the JSON as it was sent and received.
4. Long lessons passed through a keep-last-N step. Every path that shortens, summarizes, reorders or rewrites sent messages needs review, including sliding windows, client-side summaries, micro-compaction of old tool results, media caps and context-length recovery after an error.
5. Students in one classroom shared a session key, so a thinking block from one lesson could be replayed under another.

*Open question.* The team plans client-side summaries for long lessons. Whether any turns are replayed verbatim after the summary decides which fix recipe applies, so that has to be settled first.